**Q: A teammate told me the Design plugin from anthropics/knowledge-work-plugins gives you six slash commands. Is that count right, and which are they?**

Your teammate has it right. The Design plugin provides six slash commands, which are explicit workflows that you invoke yourself:

- `/critique` gives structured design feedback.
- `/design-system` audits, documents or extends a design system.
- `/handoff` generates developer handoff specs.
- `/ux-copy` writes or reviews UX copy.
- `/accessibility` runs an accessibility audit.
- `/research-synthesis` synthesizes user research into actionable insights.

These commands are separate from the plugin's skills, which are domain knowledge that Claude uses automatically when relevant. All six commands work standalone, from a description of your design or pasted screenshots, and they do more when tools such as Figma are connected.